# How to set a finished Claude Code session aside

These steps close out one task in the Claude Code CLI, start another, and keep the session picker (the list that `/resume` or `claude --resume` opens) short.

**1. Leave the session with a name.** Run `/clear` with a name as its argument:

```text
/clear release-prep
```

Claude Code saves the session you are leaving under the name `release-prep` and gives you an empty context in a new, unnamed session. Plain `/clear` treats names differently: the new session keeps a name you set with `--name` or `/rename`, though it does not keep an AI-generated session title.

**2. Return if you need to.** The saved session can be reopened with `/resume`. While you remain in the same Claude Code process, the rewind menu's previous-session entry also leads back to it.

**3. Hide it from the picker.** Open the picker and look at the keyboard hints. Archiving is available only if `ctrl+e` appears there. Highlight the session and press `Ctrl+E`.

**4. Bring it back later.** Press `Ctrl+S` in the picker to show archived sessions, highlight the one you want, and press `Ctrl+E` again.

Two consequences come with archiving. With feature-flag fetching on, `claude --continue`, which reopens the most recent session in the current directory, skips a session you archived from the picker until you bring it back or send it a message. Archiving also gives the transcript no protection from cleanup, since Claude Code still deletes it under the retention sweep rules.